Tomás is underwriting an apartment purchase. He needs to locate the building, see who owns it, and gather details about its apartments, its demographics and its financial outlook. He checks whether the Yardi Matrix plugin for Claude works at the level of a single building. Its Claude marketplace listing includes six property tools. Three are named for finding properties: `get_property_ids`, `search_properties` and `search_by_owner`. The other three begin with "fetch": `fetch_property_unit_mix`, `fetch_property_demographics` and `fetch_financial_forecast`. Their names refer to unit mix, demographics and a financial forecast, the same topics on his checklist. All six ship as part of Yardi Matrix, which the listing describes as real estate market intelligence.